**`design_systems_migration_stop_requested` (Claude Compliance API)**

`design_systems_migration_stop_requested` is an activity type returned by the Claude Compliance API's activity feed, `GET /v1/compliance/activities`. It records that a member asked to stop a migration of Claude Design projects to claude.ai artifacts before that migration had ended. The stop takes effect only on work that has not begun: after the request, the migration starts publishing no further projects, while any project it is already publishing continues without interruption.